Nothing from Mateo's inventory agent is reaching the collector, and he is guessing at causes: a wrong address, an expired token, a blocked port. The agent, written with the Claude Agent SDK, runs normally and reports no problem, so he has been changing one setting at a time.

The exporter errors can be made visible. By default the application sees no error when the OpenTelemetry endpoint is unreachable or rejects data, and the Claude Code CLI discards the telemetry. Setting `CLAUDE_CODE_OTEL_DIAG_STDERR=1` alongside the exporter variables exposes those errors.

```bash
export CLAUDE_CODE_ENABLE_TELEMETRY=1
export OTEL_METRICS_EXPORTER=otlp
export OTEL_EXPORTER_OTLP_PROTOCOL=http/protobuf
export OTEL_EXPORTER_OTLP_ENDPOINT=https://collector.example.com:4318
export CLAUDE_CODE_OTEL_DIAG_STDERR=1
```

Mateo then reads the errors through the SDK itself. In Python that is the `stderr` callback, and in TypeScript it is the `stderr` option.